**`TaskStop` input (Python Agent SDK)**

`TaskStop` is the built-in tool that stops a background task. Its input identifies the task through `task_id`, typed `str | None`, which holds the ID of the background task to stop. A second field, `shell_id`, has the same type but is deprecated, and `task_id` replaces it.

```python
{
    "task_id": str | None,  # The ID of the background task to stop
    "shell_id": str | None,  # Deprecated: use task_id instead
}
```